A landscaping contractor wants two things this year: a sense of how profit is running for estimated taxes, and a January list of the subcontractors she paid. She wonders whether one tool covers both. The tax-season-organizer skill in Anthropic's small-business plugin (GitHub repository anthropics/knowledge-work-plugins) has a Connector Query Guide that explains how to pull the right data from each connector, meaning each connected business tool such as an accounting ledger. It describes two modes. Quarterly mode pulls the profit and loss (P&L) figures. Year-end mode pulls contractor payments for 1099s. Both modes cover US federal tax, and the country check in the skill's Step 0 runs before any of these queries. The plugin assists with workflows but does not provide tax advice, so she should review the output, with a qualified professional where appropriate.